In Claude Managed Agents, `user.tool_confirmation` is the event a client sends to approve or reject a tool call that is waiting for permission. Its `tool_use_id` holds the `event.id` of the tool-use event being answered, not a `toolu_...` ID. Its `result` is `'allow'` or `'deny'`. A third field, `deny_message`, is optional and belongs only with `result: 'deny'`. With the TypeScript SDK, which exposes sessions under `client.beta`, an approval looks like this:

```ts
await client.beta.sessions.events.send(session.id, {
  events: [{
    type: 'user.tool_confirmation',
    tool_use_id: event.id,
    result: 'allow',
  }],
})
```